The `TextCitation` union wraps one of several citation location types in the Claude API C# SDK, and it offers two ways to reach the wrapped object. One is pattern matching on its `.Value` property in a `switch`. The other is calling a `TryPickCitation...` method, such as `TryPickCitationCharLocation` or `TryPickCitationPageLocation`. The pattern matching form looks like this:

```csharp
switch (citation.Value)
{
    case CitationCharLocation c:
        Console.WriteLine($"chars {c.StartCharIndex}-{c.EndCharIndex}");
        break;
    case CitationPageLocation p:
        Console.WriteLine($"pages {p.StartPageNumber}-{p.EndPageNumber}");
        break;
}
```